How an earlier trial defined its endpoints, organized its inclusion/exclusion criteria, planned its statistical analysis, scheduled visits and monitored safety can inform a new protocol, as can the overall structure of the document. Those six elements are what Claude is told to pull from published protocols in the research step of clinical-trial-protocol, the Claude Code skill from Anthropic's healthcare plugin that generates preliminary protocols for medical devices and drugs.